**How do I make the `ant` CLI talk to my local self-hosted Claude Managed Agents server?**

*I have the Docker Compose stack running on my laptop. Do I just export my sk-ant key and change the URL?*

Change the URL, but don't use your Claude API key. From the `compose` directory that holds `.env`, run:

```bash
export ANTHROPIC_BASE_URL=http://127.0.0.1:8400
export ANTHROPIC_API_KEY=$(grep '^CMA_SERVER__API_KEY=' .env | cut -d= -f2)
```

In this shell, `ANTHROPIC_API_KEY` has to carry the server API key, the value stored as `CMA_SERVER__API_KEY` in `.env`. That is the key applications send to your own server. The Claude API key has a different job: the server uses it for its model calls. If these two variables aren't set, `ant` calls the hosted service.